**Q: I review plugin submissions for our Claude organization, and I suspect people keep rebuilding things we already have. Is there any help spotting that, or do I have to search by hand?**

There's built-in help on Team and Enterprise plans. When a pending publish request looks similar to other items in your organization, it carries a **Possible duplicate** tag. Open that request from **Requests** in **Organization settings**, and its review page lists the similar items, up to three of them. Each listed item has a **Compare** link, which you can use before deciding whether to select **Approve** or **Deny**.